**Can a sandboxed command read credential files?**

Turning on the Claude Code sandbox leaves reads broad: most of the filesystem stays readable, and so does any credential file that Claude Code doesn't hide by default. Writable locations include `/tmp/claude`, the working directory, the per-user temp directory, and any directory brought in through the `--add-dir` flag, the `/add-dir` command, or the `permissions.additionalDirectories` setting. These are the limits in force until someone changes them with the `sandbox.filesystem` setting.